**The grader in another team's Claude API eval does something I'd never do. Should my audit report mark it as a bug?**

Report it as an observation and attach a suggestion. An unusual choice isn't necessarily a mistake, because an eval's author almost always has context that justifies choices an outsider would flag. The health checks themselves are declarative, but the report to a person works best as observations and suggestions. You might write, "The grader accepts only one output format. If other formats are valid answers, consider accepting them." Wording like this raises the concern and leaves the author room to explain the reason.